**Q: `ext-skills` and `ext-auth` both had a `specification/stable/` folder, so both are Stable MCP extensions, right?**

Only `ext-auth` is. Before SEP-3392 (Extension Lifecycle, created 2026-09-25), Model Context Protocol extension repositories used such words without a shared definition. In `ext-skills`, "stable" simply meant the released revision. The SEP classified that extension as Beta and moved its specification to `specification/beta/`.

`ext-auth` was handled differently. It continues to host several extensions, and each one was classified as Stable. Its `specification/stable/` and `specification/draft/` directories held two different extensions. Under the transition both go beneath `specification/stable/`, and each receives a `draft/` directory of its own for proposed changes.